A missing standard cost is never set to zero when the Claude for Manufacturing plugin works with Infor M3. The skill looks first at the last purchase price, read from `PPS200MI_LstLine`, and after that at an export or a cost that has been supplied, labelling the figure with its origin. This fallback exists because the plugin gets no standard cost from M3: it does not call `MMS200MI_GetItmPrice`.